**Questions and answers: leaving `thinking` and `effort` out of a Claude API request**

*My request sets neither parameter. Does that mean the model does no thinking?*

Not necessarily. Omitting `thinking` and `effort` hands the decision to the model's defaults. Where a model's default runs thinking, the tokens it spends are an output-token cost that nothing in your request code points to. When a response carries `usage.output_tokens_details.thinking_tokens`, that field meters the thinking spend directly.

*Can I rely on the default I remember for my model?*

No. What a Claude model does when these parameters are absent, whether it accepts `effort` at all, and which levels it supports all change across releases. Feature availability on Bedrock, Vertex and Foundry moves too. Read the answer from current documentation or the live Models API each time the question comes up.

*If I only swap the model name, does effort stay where it was?*

An unset `effort` is not pinned to anything. Defaults differ from one Claude model to another, so the same request can run one level higher or one level lower on the new model.

*What should a cost profile say about model and effort?*

It should name the model and the `effort` level in use, and state whether either was ever swept against an eval, meaning that alternatives were tried and scored on the project's own test cases. It should also say whether the model trails the current one in its tier by a generation or two.

*Why does an older model matter for cost?*

Moving up to the current model in the same tier is one of the available cost levers. Spend is judged per completed task, so read cost and quality together when evaluating the move.